Mei's team is writing an agent that books meeting rooms through several tool calls. They want thinking switched off, but they still want to receive the brief progress notes that the model writes from one call to the next.

Thinking with type 'between_tools' matches this. Thinking is turned off, and any short progress updates the model writes between tool calls come back as thinking blocks. To see which models accept it, Mei reads `items.capabilities.thinking.types.between_tools` in the `anthropic_models` data source of the Anthropic Terraform provider. For an item `m`, the Boolean is:

```hcl
m.capabilities.thinking.types.between_tools.supported
```

The value is false exactly when a request that sends 'between_tools' gets a 400 from that model. A true value does not guarantee success, because the request can still be rejected for another reason, such as an effort level the model does not allow with thinking off.